For a weekly quality dashboard, the developer of a product-catalog tagging agent wants to review the guidance that a stronger model gave his faster one. His plan is to look it up on Anthropic's side a few days after each run.

That lookup has nothing to find. The agent uses the advisor tool on Claude Platform (beta, header `advisor-tool-2026-03-01`), where an executor model consults an advisor model. The advisor's output is returned in the API response, and nothing is stored server-side after the response. The tool is eligible for zero data retention (ZDR), with restrictions applying to Covered Models.

To build the dashboard, he saves the `advisor_tool_result` block from the response's `content` when it arrives. The advisor model matters too: `claude-opus-5-6` returns encrypted advice that his application can't read, whereas `claude-opus-4-8` returns advice it can.